**One of our linked organizations runs a script on its own Admin API key. Can that really starve my job, which uses a Compliance Access Key?**

It can. The Compliance API's limit of 600 requests per minute belongs to the parent organization, and both keys draw on it. Within each 1-minute window, the count adds up calls to any `/v1/compliance/*` endpoint from every Compliance Access Key and from the Admin API keys of all linked organizations. If that script sends 500 requests in a window, 100 are left for everyone else.

A standalone Claude Console organization has no parent, so the 600-request budget applies to the organization itself, and its Admin API keys share it.